**`tool_results_rewritten`: timing of truncation**

`tool_results_rewritten` (kind `blocks_modified`) is about when tool output gets shortened. The Claude API's preserved thinking treats a `tool_result` as part of the conversation record once it has been sent, so trimming or clearing it on the client afterward is an edit. Bounding the output before its first send avoids the break. A client-side prune has one acceptable place: a declared boundary, with the prune written as a pure function of the growing history.